**Most of my team uses Claude Code through the VS Code extension rather than the terminal. Will they still be asked for our plugin's settings when they install it there?**

Yes, for some options. Once a user installs the plugin from the VS Code extension's plugins dialog, a form appears for the `userConfig` options, which are the user-supplied values declared in `.claude-plugin/plugin.json`. An option shows up in that form when it meets three conditions: it is marked `required`, it has no `default` value, and it hasn't been set yet.

If a teammate has to supply something like an API URL before the plugin is useful, give that option `"required": true` and leave out `default`, and the form will ask for it.